**I've used a few Claude plugins, and I'm guessing Popcorn has separate tools for missed calls and screened calls rather than one generic list. Correct?**

Correct. Popcorn, the Claude marketplace plugin that connects a phone number to Claude, includes both `list_missed_calls` and `list_screened_calls`, alongside the general `list_calls`. Two more listing tools sit with them: `list_agent_calls` and `list_follow_ups`. Its other tools for reviewing calls are `search_calls`, `get_call_details`, `get_transcript` and `mark_call_read`. Popcorn's marketplace listing says that you can ask Claude what a caller said, find a detail in a transcript, or catch up on follow-ups from the week, and that the Popcorn Assistant screens spam and takes messages.